**Sorting four typical Claude products by what people enter and see**

People using a coding assistant on Claude Platform ask for anything and receive the code Claude writes. In a meeting recap, you write the instructions and people get a summary. Shoppers can phrase requests freely to a shopping assistant but receive only your listings. Buyers going through a fraud check make a purchase and see "approved" or "declined." The first has open-ended instructions and open-ended output, so it is classified as promptable. The other three restrict instructions, output or both, and are classified as non-promptable, provided that the product enforces the restriction.